**Typefully - Social Media Scheduler (Claude marketplace listing)**

Typefully - Social Media Scheduler is an entry on Claude's marketplace, found at claude.com/marketplace/plugins/typefully. Its one-line description reads "Social media scheduler for great writing on X (Twitter), LinkedIn, Substack, Threads, Bluesky, and Mastodon." That line names six platforms in total. The page carries an "Add to Claude" link, which opens in a new tab.